**Prompts written for thinking disabled, now on Claude Opus 5.5**

*My Claude Opus 5 prompts were written with thinking turned off in mind. I assumed that wouldn't matter for Claude Opus 5.5. Is it something to revisit?*

Yes, revisit it. Prompts written for thinking disabled are one of the differences from Claude Opus 5 that Anthropic covers in "Prompting Claude Opus 5.5". The guide lists four more: effort calibration, user-facing progress updates, safeguard refusals, and tools for complex visual inputs. Go through those five areas when you move prompts from Claude Opus 5 to Claude Opus 5.5. Claude Opus 5.6 has a guide of its own, which compares it with Opus 5.5.